**Writing useful alerts for on-call staff**

A playlist-curation agent pages its engineers with "400 from Claude," which tells them nothing. The developer wants each alert to state the cause.

The agent runs on message threads, the Claude API beta (header `message-threads-2026-08-12`) that stores a Messages API conversation server-side. A `thread_unsupported_request` error can include `error.details.unsupported`, which maps well to alert text:

- `context_management`: the context management or compaction requested isn't supported on threads.
- `cache_control`: the request has more than 4 `cache_control` breakpoints.
- `fallbacks`: the request sets `fallbacks`, which this organization can't use with threads.
- `hipaa`: HIPAA readiness is enabled for the organization.
- `inference_hooks`: Inference hooks are turned on for the organization.

The field isn't always present, and the API can add values. For a value that the code doesn't recognize, the default branch should send the full conversation without `thread`.